**My re-apply of the Enterprise Frontier Safeguards Terraform says the ids aren't what the directory keeps from an earlier apply. I don't remember what we passed last time. How do I recover?**

Read the kept value in the error message. Claude Platform's Enterprise Frontier Safeguards (EFS) setup file prints it there: the organization id follows the first colon, and the user profile ID, if any, follows the second. If that value is right, rerun with those ids, leaving out `user_profile_id` when there is no second colon. The failed run changed nothing.

To change the ids on purpose, pass the new values with `-var` and add `"-replace=terraform_data.first_external_id"`, which replaces the state entry holding the first apply's value. Forcing the change replaces the IAM roles, and once "Test setup" has passed, Anthropic can then no longer reach your bucket.